# Reference card: emitting a Claude Code plugin hint in Node.js, Python, Go and shell

A CLI recommends its plugin to Claude Code users by writing a `<claude-code-hint />` tag to stderr. The plugin must be in an official Anthropic marketplace, such as `claude-plugins-official`. Each snippet below prints the tag only when `CLAUDECODE`, the environment variable Claude Code sets in the commands it runs, has a value. In all four, change `example-cli` to the plugin's name in the official marketplace.

**Node.js** reads `process.env` and writes with `process.stderr.write`, adding the newline itself:

```javascript
if (process.env.CLAUDECODE) {
  process.stderr.write(
    '<claude-code-hint v="1" type="plugin" value="example-cli@claude-plugins-official" />\n',
  )
}
```

**Python** passes `file=sys.stderr` to `print`:

```python
import os, sys

if os.environ.get("CLAUDECODE"):
    print(
        '<claude-code-hint v="1" type="plugin" value="example-cli@claude-plugins-official" />',
        file=sys.stderr,
    )
```

**Go** compares `os.Getenv` with the empty string and uses a raw string:

```go
if os.Getenv("CLAUDECODE") != "" {
    fmt.Fprintln(os.Stderr,
        `<claude-code-hint v="1" type="plugin" value="example-cli@claude-plugins-official" />`)
}
```

**Shell** tests with `-n` and redirects with `>&2`:

```shell
if [ -n "$CLAUDECODE" ]; then
  printf '%s\n' '<claude-code-hint v="1" type="plugin" value="example-cli@claude-plugins-official" />' >&2
fi
```

The tag text is identical across languages, and none of its three attributes is optional:

* `v` gives the protocol version. Only `1` is supported.
* `type` gives the kind of hint. Only `plugin` is supported.
* `value` identifies the plugin as `name@marketplace`.

These snippets wrap the values in double quotes. Unquoted values are accepted too, provided that they contain no whitespace.